Red underlines cover a setup class in a podcast-editing app. Its developer copied Java code that defines a cloud workspace for an AI agent but left the imports behind. She also has several IDs in her logs and cannot tell which one belongs to the workspace.

Claude Managed Agents (beta) calls this resource an environment. In the Anthropic Java SDK, the three classes used to create it share the package `com.anthropic.models.beta.environments`:

```java
import com.anthropic.models.beta.environments.BetaCloudConfigParams;
import com.anthropic.models.beta.environments.BetaLimitedNetworkParams;
import com.anthropic.models.beta.environments.EnvironmentCreateParams;
```

`EnvironmentCreateParams` has no `Beta` prefix, although it sits beside the other two. After `client.beta().environments().create(...)` returns an `environment`, its ID is read with `environment.id()`:

```java
System.out.println("Environment ID: " + environment.id()); // env_...
```

The value starts with `env_`, and that prefix lets her pick the environment ID out of the logs.